# Editor's corrections to a draft wiki page on Claude and AWS

The draft compares Claude Platform on AWS (operated by Anthropic) with the two Amazon Bedrock offerings (operated by AWS). Five sentences need fixing.

> "All three routes use a Bedrock hostname."

Claude Platform on AWS uses `aws-external-anthropic.{region}.api.aws`. The Bedrock hosts are `bedrock-mantle.{region}.api.aws` and `bedrock-runtime.{region}.amazonaws.com`.

> "The request path is `/anthropic/v1/messages` everywhere."

That path is the Messages API on `bedrock-mantle` only. Claude Platform on AWS exposes the Claude API at `/v1/{endpoint}`, and `bedrock-runtime` exposes Bedrock Converse / InvokeModel.

> "Set the `anthropic-beta` header and any beta feature works."

On Claude Platform on AWS the header passes through, but some feature limitations apply. Amazon Bedrock offers only the beta features it supports. `bedrock-mantle` reads the `anthropic-beta` header, and `bedrock-runtime` takes an `anthropic_beta` field in the InvokeModel request body.

> "New features launch on every route together."

Availability on Claude Platform on AWS is typically same-day with the Claude API, again with some feature limitations. Both `bedrock-mantle` and `bedrock-runtime` go by the Amazon Bedrock release schedule.

> "The Claude Platform on AWS client is called `AnthropicAWS` in every language."

The client is in beta, and these languages use their own names:

| Language | Name |
| --- | --- |
| C# | `AnthropicAwsClient` |
| Go | `anthropicaws.NewClient()` |
| Java | `AwsBackend` |
| PHP | `Anthropic\Aws\Client` |
| Ruby | `Anthropic::AWSClient` |
| Rust | `aws::Client` |
| TypeScript | `AnthropicAws` |